**A removal that makes no difference**

Sometimes a change is switched off in a chosen Claude API configuration and the thing it was meant to improve does not measurably move. A measured latency search on an eval reads this as grounds for leaving the change out of the result, because it prefers a result with fewer changes. The test looks at the change's own target, such as the wait it was supposed to shorten. This pruning happens in the closing stage named "Remove each kept change once", and it applies even though the change was earlier marked kept.